**Got prose at index 0 instead of my tool call**

*I gave Claude a `get_weather` tool, streamed the reply, and the first thing out was "Okay, let's check the weather". Did the tool get skipped?*

Keep reading the stream. In the Claude Messages API, a streamed tool-use response can put a text block ahead of the call. In an example `get_weather` stream from `claude-opus-5`, the block at index 0 is `text`: it sends `text_delta` events spelling out "Okay, let's check the weather for San Francisco, CA:" and then closes. The `tool_use` block opens right after, at index 1:

```sse
event: content_block_stop
data: {"type":"content_block_stop","index":0}

event: content_block_start
data: {"type":"content_block_start","index":1,"content_block":{"type":"tool_use","id":"toolu_01T1x1fJ34qAmk2tNTrN7Up6","name":"get_weather","input":{}}}
```

Check each block's `type` rather than assuming that index 0 holds the call.